**What happens when a Code Mode redaction hook fails**

*If my redaction script throws an exception, does Claude Code withhold the output?*

It does not. A crash, a timeout, or invalid JSON from the hook all have the same effect: Claude receives the original output. This concerns a `PostToolUse` hook matching `REPL`, the tool that runs the JavaScript Claude writes in the experimental Code Mode.

Write the hook so that it catches its own errors. On failure, it should still print a copy of `tool_response` as `updatedToolOutput`, with placeholder text in each field you normally redact, such as `result`, `stdout`, and `stderr`.